**The ECS service and load balancer were skipped on a first gateway run**

A first scripted deploy of Claude apps gateway on AWS Fargate may end without the ECS/ALB part, listing missing inputs and showing a `create-secret` command. The cause is an absent prerequisite: the ACM (AWS Certificate Manager) certificate, the Okta OIDC client secret in AWS Secrets Manager, or both. Once the two exist, running the script again is the fix. A finished run also lists the manual steps still left to do. This behavior comes from `setup.sh` in the `examples/gateway/aws` bundle of the `anthropics/claude-code` repository.